"Genetic Screen Hits Wall" is the illustrative example that the Decision Tree Navigation skill in Anthropic's bio-research plugin uses for a major branch point. Instead of endless troubleshooting, the skill offers three alternatives. The first is to redo the computational analysis with a larger genome dataset. The second is to use AlphaFold models to search for similar folds. The third is to print and test a larger candidate set, on the grounds that DNA synthesis is cheaper now.